Scheduled deployments, part of the Claude Managed Agents beta, pair an agent with a recurring cron schedule. Whenever the schedule fires, the platform creates a session autonomously, so the developer does not have to start each run. The feature is meant for work whose cadence is predictable. Typical cases are a triage pass every night, a compliance scan once a week and a monitor that runs each hour. Calls to the feature require the `managed-agents-2026-04-01` beta header.